**Uploading a file to the Claude API**

The Claude API stores a file through the Upload File method, part of the beta Files endpoints. The request is a `POST` to `/v1/files`. Its body is form-data rather than JSON, which means that the content travels as named parts and the request carries the header `Content-Type: multipart/form-data`.

Two parts make up that body. The part named `file` holds the binary content to upload. The part named `expires_in_seconds` is an optional number that gives the file a limited lifetime.

Upload File also accepts three headers, each of them optional:

- `anthropic-version` is a string.
- `anthropic-beta` is an array of AnthropicBeta values.
- `anthropic-workspace-id` is a string.

A complete upload with curl needs only the `file` part, as this command shows. The API key is read from the `ANTHROPIC_API_KEY` environment variable and sent as a bearer token.

```bash
curl https://api.anthropic.com/v1/files \
    -H 'Content-Type: multipart/form-data' \
    -H 'anthropic-version: 2026-10-21' \
    -H "Authorization: Bearer $ANTHROPIC_API_KEY" \
    -F 'file=@/path/to/file'
```

The method returns a `BetaFileMetadata` object, a description of the stored file. In the example 200 response, the object carries an `id` such as `file_011CNha8iCJcU1wXNR6q4V8w`, a `created_at` timestamp, the `filename`, the `mime_type`, the size in `size_bytes`, a `type` of `"file"`, a `downloadable` flag, an `expires_at` timestamp and a `scope`. The `scope` value is itself an object, with its own `id` and `type`.